# Worked example: reviewing rooms, account configuration and calendars in Zoom

A developer wants to review a Zoom Rooms deployment and then add a calendar resource. She picks endpoints from the Zoom plugin's reference file, `partner-built/zoom-plugin/skills/rest-api/references/rooms.md` in anthropics/knowledge-work-plugins, which gives the base URL as `https://api.zoom.us/v2` and an operation ID for every call.

Her first three requests are reads:

```
GET /rooms                    listZoomRooms
GET /rooms/account_profile    getZRAccountProfile
GET /rooms/account_settings   getZRAccountSettings
```

These list the Zoom Rooms and get the account-level profile and settings. A missing room could be added with `POST /rooms` (`addARoom`). Account-level changes would be a `PATCH` to the same two account paths, through `updateZRAccProfile` and `updateZoomRoomAccSettings`.

She then turns to the Zoom Rooms Calendar endpoints, where calendar resources sit beneath a calendar service:

```
GET  /rooms/calendar/services                        getCalendarServices
GET  /rooms/calendar/services/{serviceId}/resources  getCalendarResourcesByServiceId
POST /rooms/calendar/services/{serviceId}/resources  addACalendarResourceToCalendarService
```

The first call lists the services, the second lists one service's resources, and the third adds a resource to that service. To look at a single resource, she sends `GET /rooms/calendar/services/{serviceId}/resources/{resourceId}` (`getCalendarResourceById`). To start the calendar service sync process, she sends `PUT /rooms/calendar/services/{serviceId}/sync` (`syncACalendarService`).

Deletion exists at two depths, and the path decides which object is removed. `DELETE` on the path ending in `/resources/{resourceId}` deletes one calendar resource (`deleteACalendarResource`). `DELETE /rooms/calendar/services/{serviceId}` deletes a calendar service (`deleteACalendarService`).